**`canUseTool` option**

`canUseTool` is a TypeScript Agent SDK option of type `CanUseTool` (default `undefined`) that supplies a custom permission function to `query()`. The SDK invokes it only when the permission flow falls through to a prompt. Calls that `allowedTools`, allow rules or `permissionMode` already auto-approved never reach it. There is one limit on allow rules to remember: they don't pre-approve the actions that no mode auto-approves.